`requires_action` is the `stop_reason` type that marks a Claude Managed Agents (beta) subagent as waiting on your client. It arrives on the primary thread (the session-level event stream) inside a `session.thread_status_idle` event. That event also gives the subagent's thread in `session_thread_id` and its name in `agent_name`, while `stop_reason.event_ids` holds the IDs of the pending events.

```json
{
  "type": "session.thread_status_idle",
  "id": "sevt_01ABC...",
  "session_thread_id": "sthr_01DEF...",
  "agent_name": "code-reviewer",
  "stop_reason": {
    "type": "requires_action",
    "event_ids": ["sevt_01XYZ..."]
  }
}
```